**Q: How does the /math-proof:siege judge return to a goal it proved before raising it?**

In the math-proof plugin's siege skill, the judge's ledger numbers each claim, and the newest [GOAL] line is the goal. To come back, the judge re-states the earlier goal as a `PROVED: [GOAL] …` line citing its old entry as "entry N" or "#N", placed after any other [GOAL] line in that round's block. Below it go its certifications as [AUDIT] lines, each naming its verify query's locator and citing the new line's number. If `DIR/ledger.md` ends at entry 23 and the re-stated goal is the block's second line, it is entry 25. One [AUDIT] line suffices when the re-stated goal cites the earlier entry; otherwise two are needed, from separate queries.